Suppose a Claude API agent's history already contains `[elapsed 40s]` and `[elapsed 131s]`, and the loop is about to send another request at 252 seconds. Both older markers remain, and `[elapsed 252s]` is added to the newest `user` message. Keeping them preserves the prompt prefix that was cached, which lets the next request match it. The system prompt is untouched throughout, and a lead agent and its helpers see a single common count. These rules define how the elapsed-time clock is maintained, as Anthropic ran it with Claude Opus 5.5.